Thirty cents per million tokens (MTok) for prompt cache hits and refreshes goes with a $3 / MTok base input price and a $15 / MTok output price in Anthropic's model price table. Cache writes at this level are $3.75 / MTok for the 5-minute cache and $6 / MTok for the 1-hour cache. Claude Sonnet 4.6 has these rates. So do two retired models: Claude Sonnet 4, which survives only on Claude Models on Google Cloud (Google managed), and Claude Sonnet 4.5, which survives only on Amazon Bedrock (bedrock-runtime).